**Q: One corner of my company profile looks pretty empty and my bullets feel vague. What does fsi-strip-profile suggest?**

For vague bullets, Anthropic's fsi-strip-profile skill (investment-banking plugin, anthropics/financial-services) lists packing techniques. Combine related facts, as in "HQ: Austin, TX; Founded: 2003; 140K employees". Always include numbers: "$50B revenue" instead of "large revenue". Add context, as in "EBITDA margin: 25% (vs. 18% industry avg)". Include year-over-year changes, like "Revenue: $125M (+28% YoY)", and percentages, like "Enterprise: 62% of revenue".

For a sparse quadrant, it suggests adding segment breakdowns with %, geographic revenue splits, customer concentration, recent contract wins with dollar values, guidance versus consensus, or insider ownership %.